**What is the Security Guidance plugin I keep seeing mentioned for Claude?**

Security Guidance is a plugin in the Claude plugin marketplace, listed at claude.com/marketplace/plugins/security-guidance. Its job is security review for code that Claude generates. The listing describes three kinds of checking: pattern-based warnings when files are edited, an LLM-powered review of the diff on Stop, and an agentic reviewer for commits. The edit-time check is a hook that runs automatically, with no commands needed, and warns about potential security vulnerabilities before Claude's change is applied.